Finding `relay authenticated` in the tunnel client's log tells you that Anthropic accepted the connect token, but it doesn't tell you which path the connection took. On a running Claude Enterprise MCP tunnel stack that is being moved to an HTTP forward proxy, a client that never received the proxy's address goes straight to Anthropic and passes those Verify checks anyway. It drops offline when your network team or the egress policy blocks direct traffic. Direct access therefore has to remain available until a different test passes: the tunnel client's `doctor` check, which shows how the client connects.